# How to handle every `Projects` tool result in the TypeScript Agent SDK

The `Projects` tool in the TypeScript Agent SDK returns `ProjectsOutput`, a discriminated union: one field, `method`, tells you which of five shapes you hold, and it mirrors the method in the input.

1. **Surface the notice first.** Any of the five variants may carry an optional `notice` string, so check it before branching.
2. **Read the overview from `project_info`.** It gives `name`, `description`, `instructions`, a `docs` list of `path` and `created_at` pairs, optional `files` and `sync_sources` arrays, and a `knowledge` object holding `knowledge_size` and `max_knowledge_size`.
3. **Look in two places for `project_read`.** Small text docs come inline in `content`. Larger docs are written to the path in `local_file` instead.
4. **Branch on `rag` for `project_search`.** With the project's index available, `rag` is true and `hits` holds results with optional `name`, `doc_uuid` and `text`. Otherwise the tool falls back to `docs`, a list of paths.
5. **Confirm changes.** `project_write` returns `path`, `doc_uuid` and a `replaced` boolean, plus optional `present_to_user` and `local_path`. `project_delete` returns `path` and a `deleted` boolean.

```typescript
function report(output: ProjectsOutput) {
  if (output.notice) console.log(output.notice);
  switch (output.method) {
    case "project_info":
      return `${output.name}: ${output.knowledge.knowledge_size}/${output.knowledge.max_knowledge_size}`;
    case "project_read":
      return output.content ?? output.local_file;
    case "project_search":
      return output.rag ? output.hits : output.docs;
    case "project_write":
      return `${output.path} (${output.doc_uuid}) replaced=${output.replaced}`;
    case "project_delete":
      return `${output.path} deleted=${output.deleted}`;
  }
}
```